C# powers the gear-advice chat of a camping rental shop, and SPIRE Agent identifies its servers. The developer has found in-process token examples for the Claude API in Python and Go, the two languages with mature SPIFFE Workload API clients, and needs a route for her own stack.

For other languages, Workload Identity Federation works through a file. She fetches the JWT-SVID, the workload's signed identity token, with her runtime's SPIFFE Workload API client or by running `spire-agent api fetch jwt`, and writes it to a file. She then sets `ANTHROPIC_IDENTITY_TOKEN_FILE` to that path, along with `ANTHROPIC_FEDERATION_RULE_ID`, `ANTHROPIC_ORGANIZATION_ID`, `ANTHROPIC_SERVICE_ACCOUNT_ID` and `ANTHROPIC_WORKSPACE_ID`. This is the same method used when spiffe-helper maintains the file, and it works in every Anthropic SDK language. The SDK reads the file on every token exchange and picks up the most recently written token.